Anthropic's approval for customer-owned storage occasionally can't be checked at the moment you register, activate, or attach a bucket through the Admin API (External Storage, under the Enterprise Frontier Safeguards beta). The request then makes no change and needs no editing. Read the `Retry-After` header, pause for that many seconds, and repeat the identical request. You can identify this situation by a 503 status together with `error.details.error_code` set to `authorization_check_unavailable`.